Picture a Build-tier organization on Claude Models on Google Cloud (Anthropic managed) whose calls go through for part of an afternoon after it has spent its monthly allowance, and then stop. The extra calls succeeded because counting recent usage can take a few hours, and they are billed. Access returns the next month, or earlier if a request for higher limits restores it. The threshold at work is the monthly spend cap, which the Start and Scale tiers also have.